To steer Claude toward a particular tool, the author of a Model Context Protocol (MCP) server can name that tool in the wording of a prompt, the pre-built instructions the server gives clients. Claude Academy's document-management example does this with the line "Use the 'edit_document' tool to edit the document." The surrounding text sets the goal of rewriting a document in markdown syntax, supplies the document's id, and requests headers, bullet points and tables as necessary. These instructions make up the example's `format` prompt.